**`bash_code_execution_result`, the middle layer around Skill files**

`bash_code_execution_result` is the second of three nested types that lead to a file generated by an Agent Skill in a Claude Messages API response, with current code execution tool versions:

```text
bash_code_execution_tool_result      (content block)
  bash_code_execution_result
    bash_code_execution_output       (items, each with a file_id)
```

It sits inside the content block and holds the output items. All three names begin with `bash_` because the code execution tool runs the Skill's code through its Bash sub-tool.